**Our traces show Claude Fable 5.2 launching a subagent just to look over code it had written. We never asked for a review. Known behavior?**

Anthropic observed it at higher effort levels such as `xhigh` and `max`. In an agentic coding product, Claude Fable 5.2 used subagents to review its own work, which Claude Fable 5.1 didn't do on the same tasks. Effort is the setting that governs how much the model thinks, how many tool calls it makes and how many tokens it uses, so check which level your sessions run at. The default for Claude Fable 5.2 on the Claude API is `high`.

Subagents can make up a large part of what a session costs, so it is also worth confirming which model your subagents use by default.